A complete enumeration of Artifacts through the Claude Compliance API should carry no time filter. Time-bounded queries run against an index that is only eventually consistent, and older Artifacts, those published before the last-update timestamp was recorded, have a null value and never match. When a date range is what is wanted from `GET /v1/compliance/apps/code/artifacts`, it is expressed in RFC 3339 format through `updated_at.gt`, `updated_at.gte`, `updated_at.lt` or `updated_at.lte`, which combine with AND so that the tightest bound applies.